A one-person shop runs a sailing-weather briefing service whose marinas pay for their own Claude requests. The developer has no background jobs and would rather learn about a departed marina only when something breaks.

Linked billing, part of the Claude Platform OAuth beta (behavior can change, and it might not suit production), leaves room for that reactive approach. Anthropic sends your app no notice when a customer unlinks, so a refused request is the signal. After an unlink, a request that bills the customer gets `403 user_profile_billing_not_authorized`, and one sent with the customer's access token can get `401 authentication_error` instead.

When a refusal arrives, take two steps in order. Find the cause of the refusal first. Then check whether the customer is still linked by calling `GET /v1/user_profiles/{id}` for their user profile, the record in your organization that you created to link them.